**`libc6 (>= 2.34)` when installing Claude Desktop**

`libc6 (>= 2.34)` is a dependency that apt can name when it stops installing the Claude desktop app on Linux (beta) with `The following packages have unmet dependencies` or `Unsatisfied dependencies`. It means the distribution is older than the package supports. Ubuntu 20.04, for instance, ships `libc6` 2.31. The fix is to upgrade the system to Ubuntu 22.04 or later, or to Debian 12 or later.